Turn-inflating ritual is prompt text that pushes an agent toward extra turns: forced plan files, re-reading after every edit, and running the full test suite after every change. In one measured case from a cost-reduction search for a Claude-powered app, a dated prompt opener was full of it, and an audit rated its removal an obvious cost win. The cleaned opener saved nothing. Per-run cost was bound by turn count and context growth, not by the text of the opener.